**Q: Our metrics say a long, search-backed Claude answer used only a handful of output tokens. That can't be right. What did we misread?**

You probably recorded the `usage` object from `message_start`, the first event of the Messages API stream. Usage appears again in `message_delta` near the end, and the two sets of numbers can be far apart. Anthropic's streamed web search example on Claude Opus 5.6 shows `input_tokens` of 2679 and `output_tokens` of 3 in `message_start`. By `message_delta`, the figures are 10682 and 510.

So the input count changed as well as the output count. Both events also include `cache_creation_input_tokens` and `cache_read_input_tokens`, and both fields are 0 at the start and at the end of that example. Read `message_delta` for the figures reported at the end of the response.